A startup founder maintains a hand-rolled `while` statement that sends a question to a model, parses which function it wants, runs the function, appends the output and tries again. It breaks often. The Claude Agent SDK for Python replaces that code with its own agentic loop, which runs once tools are configured through `mcp_servers` and `allowed_tools` in `ClaudeAgentOptions`. The model sees the tools in its context and decides which to call and with what arguments. The SDK executes them, the results go back to the model, and the cycle repeats until the model has what it needs to write its answer. The founder writes only the tools, as `@tool`-decorated async functions, and the SDK handles orchestration. Stage 1 of Anthropic's agent-sdk-workshop guided demo shows this loop with `claude-sonnet-4-6` gathering news and financials before writing a company briefing.